Before counting on very long batch responses, check the model against the supported list. Five Opus versions qualify (Claude Opus 4.6, 4.7, 4.8, 5 and 5.5), along with three Sonnet versions (Claude Sonnet 4.6, 5 and 5.5) and one Haiku version (Claude Haiku 5.5). With any of them, a Message Batches API request can produce as many as 300k output tokens. The feature is in beta and is enabled by the header `output-300k-2026-03-24`.